# Worked example: pricing one workload on four Claude models

A team is planning a service on Claude Platform that reads photographed invoices in several languages and writes out their contents as text. Every current model qualifies: Claude Fable 5.2, Claude Opus 5.6, Claude Sonnet 5.6 and Claude Haiku 5.5 all take text and images as input, return text, are multilingual and can use tools. The choice therefore rests on price and fit.

Assume 10 MTok (million tokens) of input and 2 MTok of output a month, held equal across models for simplicity.

- **Claude Haiku 5.5** (`claude-haiku-5-5`) is priced from $0.10 input and from $0.50 output per MTok. The sum is 10 × $0.10 + 2 × $0.50 = $2. Because both rates are starting prices, $2 is a lower bound.
- **Claude Sonnet 5.6** (`claude-sonnet-5-6`) charges $2 and $10, so 10 × $2 + 2 × $10 = $40.
- **Claude Opus 5.6** (`claude-opus-5-6`) charges $4 and $20, so 10 × $4 + 2 × $20 = $80.
- **Claude Fable 5.2** (`claude-fable-5-2`) charges $8 and $40, so 10 × $8 + 2 × $40 = $160.

Fit comes next. If invoices arrive in bulk and each answer is needed fast, Claude Haiku 5.5 matches, being the fastest model and meant for high-volume, latency-sensitive tasks. Claude Sonnet 5.6 is the everyday-task model, with the best blend of speed and intelligence. Claude Opus 5.6 targets complex projects. Claude Fable 5.2, the most capable, costs twice as much as Claude Opus 5.6 here and is intended for demanding reasoning and long-horizon agentic work.